# Worked example: a pull request reviewer defined entirely in Python

**Goal.** Build a review script with the Python Agent SDK whose configuration lives in code and does not depend on Claude Code's user, project or local settings files. This pattern is called an SDK-only application.

```python
import asyncio
from claude_agent_sdk import AgentDefinition, ClaudeAgentOptions, query


async def main():
    async for message in query(
        prompt="Review this PR",
        options=ClaudeAgentOptions(
            setting_sources=[],
            agents={
                "code-reviewer": AgentDefinition(
                    description="Reviews code changes",
                    prompt="You are a code reviewer. Report issues in the diff.",
                ),
            },
            allowed_tools=["Read", "Grep", "Glob"],
        ),
    ):
        print(message)


asyncio.run(main())
```

**The empty list.** `setting_sources=[]` opts out of the three filesystem sources. It needs a release newer than Python SDK 0.1.59, because that version and earlier ones ignored the empty list and loaded the files anyway; the TypeScript SDK is unaffected. Managed policy and certain other inputs are independent of `setting_sources` and still load.

**The subagent.** `AgentDefinition` is a dataclass that configures a subagent in code. It sits in the `agents` dict under a name, here `"code-reviewer"`. Two fields are mandatory and both appear above: `description` says in natural language when the agent should be used, and `prompt` is the agent's system prompt. Every other field is optional.

**The subagent's tools.** This definition has no `tools` field, so the reviewer inherits every tool available to subagents. To give it an explicit set, list the tool names:

```python
reviewer = AgentDefinition(
    description="Reviews code changes",
    prompt="You are a code reviewer. Report issues in the diff.",
    tools=["Read", "Grep", "Glob"],
)
```

The revised reviewer has those three tools available to it.